**Q: One of my rows in `claude agents` jumped to `Needs input`, but its text didn't change. It turned out another session had sent it a message. Shouldn't the row tell me that?**

It does from Claude Code v2.1.257 onward. That release made a background session holding a cross-session message for your approval show `approve message from` on its `Needs input` row in agent view (research preview), along with the sender's address and the name the sender claims. The name is only what the sender claims, and the address appears alongside it.

What you saw matches versions before v2.1.257. The row moved to `Needs input` but kept its previous text, so nothing in `claude agents` named the waiting message or its sender.